**We run a tutoring agent for a few thousand students. If all of their notes add up to more than 10,000 memories, are we over the limit?**

Only if they share one store. In Claude Managed Agents, a memory store (a beta feature that holds information an agent carries across sessions) can contain at most 10,000 memories, and the count is kept separately for each store. Several stores can together hold more than 10,000 as long as none reaches that number alone.

For a tutoring agent, give every student a store, put shared domain knowledge such as subject material in another, and keep project-specific context, such as one course's conventions, in its own store. Narrowly scoped stores are less likely to fill up than a single general-purpose one.